`getSupportedJsApis()` is a Zoom Apps SDK method that returns `supportedApis` at runtime. The Zoom plugin's troubleshooting guide pairs it with the object returned by `config()`, which exposes `unsupportedApis`, `clientVersion` and `runningContext`, and logs all four values for debugging:

```javascript
const { supportedApis } = await zoomSdk.getSupportedJsApis();
console.log('Supported APIs:', supportedApis);

const config = await zoomSdk.config({...});
console.log('Unsupported:', config.unsupportedApis);
console.log('Client version:', config.clientVersion);
console.log('Running context:', config.runningContext);
```